Cost-driven grader choice is a pitfall in evals of Claude-powered apps. It happens when a programmatic check (code such as exact match, contains-substring or schema validation) is picked because it is deterministic and free, even though the property being measured needs judgment. Preferring the cheaper method is right only among methods that genuinely measure what the app's owner cares about. Where a property needs judgment, the eval should use a judge and accept the higher cost.